**`max_tokens` as a shared budget on Claude Fable 5.1**

`max_tokens` caps everything Claude Fable 5.1 produces in one reply, including the reasoning or drafting that comes before the visible answer. When the cap is hit before the answer is finished, the response is cut off. Because thinking can run longer at `xhigh` and `max` effort, requests for long deliverables at those levels need a value with room for both the thinking and the reply. The expected reply length alone is too small a basis.